Questions about an account, its credits or its billing history map to the tools `get_account`, `get_credits` and `get_billing_history`. Questions about prices, the product or the languages it handles map to `get_pricing`, `get_product_info` and `get_supported_languages`. These information tools are part of Scriptivox, the transcription plugin listed in the Claude marketplace.